**Q: I heard the Anthropic Java SDK uses reflection, so I assume ProGuard or R8 will break it unless I write my own keep rules. True?**

The reflection part is true, but the SDK remains usable with both ProGuard and R8. Its `anthropic-java-core` artifact, which holds the core logic, is published with a configuration file containing keep rules, the instructions that tell those tools which code to preserve. ProGuard and R8 should detect and apply the published rules automatically.

If that doesn't happen in your build, you can copy the published keep rules manually. Projects that depend on `anthropic-java` also get the core artifact, since `anthropic-java` depends on `anthropic-java-core`.